**Worked example: from a good Cowork task to a shared /ask-the-company skill**

Priya leads a platform team and has been testing an "Ask the Company" agent in Claude Cowork, an internal agent that answers engineers' questions with citations. Her working folder, `Platform / ask-company`, holds the service catalog, glossary and team directory. She created a project from that folder at the start, so the catalog and her ground rules have stayed attached while the agent changed.

Claude now answers her three test questions well, which is the point at which the work is ready to become a skill, a named and saved version of the setup that others can use. She sends:

```text
Make what we've done in this task so far into a skill called /ask-the-company.
```

A few minutes of conversation fit the skill to her stack. She layers in four things:

- which spaces and repos to search first
- the threshold at which Claude should say "I'm not sure"
- the tone of the answers
- the systems that are off-limits

Next she reviews the skill. She checks whether Claude has saved it, and saves it herself if it hasn't.

Two steps bring the agent to her colleagues. She publishes it as an artifact, which gives anyone in the organization one link to ask. She also shares `/ask-the-company` workspace-wide, so that every engineer gets her sources, her routing table (the reference files consulted before any other search) and her confidence rules.